**Q: I saw something called Instant Website by WeInc. Does it just give me HTML files that I have to host somewhere myself?**

No. Instant Website by WeInc is a plugin listed in the Claude marketplace, and what it produces is a real website on the internet. You give Claude a sentence about your business, and the result is a live link that anyone can visit. WeInc's listing states that the output is "not a mock-up or a code file." Once you approve the private preview, the site goes live on its own weinc.app address, so there is no code file for you to upload.